Step 2 of the prospect-intake skill, titled "Clean the Files", belongs to Anthropic's Claude for Financial Advisors plugin. It tells Claude to dispatch one `claude-for-financial-advisors:statement-extract` subagent for each file a prospective client has provided, and to send all the dispatches in a single message so the files are read concurrently. Each file gets its own call in the same response:

```
Agent(claude-for-financial-advisors:statement-extract)
run_in_background: false
```

Running in the foreground means every extracted record arrives as its call's result inside the same turn.